Setting the thinking `type` to `"adaptive"` asks Claude to determine whether and how much to think. On the Messages API, models that support the value, such as Claude Opus 5.6 and Claude Sonnet 5.5, accept it in this form:

```json
{
  "thinking": {"type": "adaptive"}
}
```

The value's validity depends on the endpoint as well as the model. Through Claude's OpenAI SDK compatibility endpoint, `"adaptive"` gets a 400 error. Anthropic's OpenAI SDK compatibility page lists the values that work there.